**After declaring my MCP server on a Claude Managed Agents agent, does anything go in `tools`? And must I drop the agent toolset to make room?**

Add an `mcp_toolset` entry to `tools`, with `mcp_server_name` matching the server's `name` in `mcp_servers`. Nothing has to be dropped, since it can sit beside `agent_toolset_20260401` in the same array. This body for `POST /v1/agents`, sent with the beta header `anthropic-beta: managed-agents-2026-04-01`, includes both:

```json
{
  "name": "MCP Agent",
  "model": "claude-opus-5-6",
  "mcp_servers": [
    { "type": "url", "name": "my-tools", "url": "https://my-mcp-server.example.com/sse" }
  ],
  "tools": [
    {
      "type": "agent_toolset_20260401",
      "default_config": { "permission_policy": { "type": "auto" } },
      "configs": [
        { "name": "web_fetch", "enabled": false },
        { "name": "web_search", "enabled": false }
      ]
    },
    { "type": "mcp_toolset", "mcp_server_name": "my-tools" }
  ]
}
```

The value `my-tools` appears in both places, linking the toolset to the declared server.